**`event.event.id`, `event.event_id`, and `event.id`**

`event.event.id`, `event.event_id`, and `event.id` are three Python attribute paths to one identifier in a Claude Managed Agents (beta) preview loop. The first applies to `event_start`, where `event.event.type` names the type being previewed. The second applies to `event_delta` fragments, and the third to the buffered `agent.message`. All three hold the same value for a given message, so it works as the preview map's key.

```python
match event.type:
    case "event_start":
        key = event.event.id
    case "event_delta":
        key = event.event_id
    case "agent.message":
        key = event.id
```